**Q: Which endpoints does the Claude API give me for looking up models?**

The Models API, part of the Claude API, has two endpoints, and both use the GET method.

```
GET /v1/models
GET /v1/models/{model_id}
```

The first is named List Models, and it lists the available models. The second is named Get a Model, and it gets one specific model, identified by the `model_id` segment of the path. List Models suits the case where you want to see what is on offer. Get a Model suits the case where you already have a model's ID and want that model alone.